The policy lead at a car-enthusiast forum hands over a spreadsheet with two columns, rule name and meaning. The existing Python moderation code sends Claude only the first column, stored as `unsafe_categories`. To get both columns into a Claude API prompt, replace that collection with `unsafe_category_definitions`, a mapping from each category name to its definition, and format one pair per line.

```python
unsafe_category_str = "\n".join(
    f"{category}: {definition}"
    for category, definition in unsafe_category_definitions.items()
)

assessment_prompt = f"""Determine whether the following message warrants moderation, based on the unsafe categories outlined below.

Message:
<message>{message}</message>

Unsafe Categories and Their Definitions:
<categories>
{unsafe_category_str}
</categories>"""
```

The forum post goes inside `<message>` tags and the name-definition pairs go inside `<categories>` tags. The prompt then continues with instructions for the JSON reply. With this layout, Claude sees each rule's name together with what it means.